**Which parts of a Claude Managed Agents session does the `auto` evaluation treat as coming from me, the developer?**

Two places: the text you post in `user.message` events, and the description of a `user.define_outcome` event. Under the `auto` permission policy the server evaluates each tool call, and it reads text in those places as your intent. That text can lead it to allow a call it would otherwise deny, though some calls are evaluated as high-risk regardless of what you write.

End-user text that you relay in either place counts as your intent as well, even when it is untrusted, and it can get a call allowed. Put `always_ask` on every tool you would not let that end user run without review.